**What did Cove's engineers notice about how Claude 3.5 Sonnet follows instructions?**

Mike Chu, co-founder and engineering lead at Cove, a visual AI workspace company, compared it with his experience of many different models. In the Cove customer case study on claude.com, he said that "sometimes you reach a point where no matter how you phrase something, the model just stops listening and feels like it has a mind of its own." His view of Anthropic's model was different: "With Claude 3.5 Sonnet, it keeps listening and follows instructions more reliably." The observation is Chu's own assessment, and it applies to Claude 3.5 Sonnet specifically.